If the shell cannot find `ant` after a source install of the Claude API's command-line tool, check whether `PATH` includes the directory where Go placed the binary, `$(go env GOPATH)/bin`. This line appends it:

```bash
export PATH="$PATH:$(go env GOPATH)/bin"
```

The source install has one version requirement: the Go toolchain must be 1.26.11 or a later release. The command that installs the `ant` CLI this way is `go install`:

```bash
go install github.com/anthropics/anthropic-cli/v2/cmd/ant@latest
```